The interception CA is the certificate authority that Claude Code's self-hosted Agent Proxy uses to sign a certificate for each host a session reaches. For that reason, sessions trust this CA's certificate. What they trust is the certificate, not the CA's private key, although the proxy itself reads both from the PEM file at `SELF_HOSTED_AGENT_PROXY_CA_FILE`.